Building and deploying AI applications while data stays governed is possible for Snowflake customers because Claude operates inside Snowflake's own security perimeter. This mattered to the selection: in Anthropic's case study on the company, security is described as having played a crucial role when Snowflake decided on Claude.